"Verify twice" and "be maximally thorough" are stale prompt instructions, written to compensate for an older model, that cost money when a newer model follows them too literally. Anthropic's support-desk evaluation measured the effect on Claude Opus 5. Deleting "verify twice" reduced the cost per ticket, and deleting "be maximally thorough" reduced it by almost the same amount.